A streamed response arrives as a sequence of `message_*` / `content_block_*` events, while the non-streaming endpoint returns one complete message. The code that turns the first into the second is called the streaming accumulator. To test it, the Anthropic SDK for PHP keeps a set of shared table-test cases, which are found under `fixtures/` in the anthropics/anthropic-sdk-php repository on GitHub.